To freeze everything under `/v1/agents` on Claude Platform on AWS, count the write routes: `POST /v1/agents` creates, `POST /v1/agents/{id}` updates, and `POST /v1/agents/{id}/archive` archives. There is no fourth route for deletion, since agents cannot be hard-deleted. The IAM policy therefore denies `CreateAgent` and `UpdateAgent` for the first two routes, and for the archive route it denies `ArchiveAgent`.